**Q: So if I add my own tool through `build-connector`, I'm guessing it follows the same approval rules as the built-in connectors and doesn't get special treatment?**

That's right. In the report-pack skill of Anthropic's Small Business plugin, once `build-connector` has made the connection, the tool joins the skill like any other optional connector and falls under the same approval gates. A gate is a point where Claude pauses for the owner's go-ahead. In report-pack, for example, a brand-new report pack needs one confirmation of its spec before it runs. The `build-connector` skill is what Claude offers when an owner wants to use a tool that isn't connected or listed, and a tool added that way gets no exemption from those gates.